Tool call rules in an Inference hooks AI security server (Claude Enterprise only) follow different standards for denying and allowing. A deny rule should fire when any one value matches, because a rule that needs several values lets the call through if one differs or is missing. An allow rule should not rest on a name or `tool_info.type` alone, as another tool can share those values. The server's address is confirmed only by an `origin` whose `verified_origin` is `true`.